A mobile app and an internal tool that both call the Claude API may each need their own people, service accounts, Developer API keys, and resource limits. Splitting them doesn't require giving up centralized billing and administration, because Claude Platform can divide usage inside a single organization. Each division gets an ID such as `wrkspc_01JwQvzr7rXLA5AGx3HKfFUJ`, recognizable by its `wrkspc_` prefix, and is called a workspace.